Amara, a workspace administrator, is asked how long the company's Claude data is kept and wants the enforced answer instead of an old note. The Claude Compliance API returns it from `GET /v1/compliance/organizations/{organization_id}/settings` under `data_retention_periods` (type `data_retention`), a map keyed by data type. An example entry:

```json
{
  "type": "data_retention",
  "name": "data_retention_periods",
  "value": {
    "all": { "type": "fixed", "duration": 6, "timescale": "month" }
  }
}
```

A `fixed` period has a `duration` and a `timescale` of `day` or `month`, counted from each item's last activity. An `indefinite` period keeps data with no time limit. The key `all` covers every data type and is the only key when it appears. If a data type has no key, no organization-level period set by an administrator is in force for it, though Anthropic's service defaults may still apply.